Lucía in procurement has just signed for a new scheduling assistant and wants it on the legal team's record today, though nobody has decided how the EU AI Act treats it. The Add flow of the ai-inventory skill, in Anthropic's claude-for-legal ai-governance-legal plugin, allows that.

Claude is instructed to ask one field at a time, or to accept a paste. Five fields are required: `name`, `owner`, `description`, `status` and `eu_nexus`, the last recording whether the system is deployed in, offered to users in, or produces outputs affecting people in the EU/EEA. The status must be one of these values:

```
planned | in_development | in_production | deprecated
```

The other fields can be deferred, and the skill has Claude say so explicitly. Assigning the role and risk tier can happen later with:

```
/ai-governance-legal:ai-inventory classify <id>
```